**How to search your configuration for upgrade hazards (self-hosted Claude Managed Agents 0.20.0)**

A text search finds several upgrade problems early. Run it over the new release's settings and over your own authorization service and proxy configuration:

```bash
grep -rnE 'ssl=|channel_binding=require|authorizer@v1|X-Cma-Extension-Interface|cma-onprem|\./bin' .
```

Read each match as follows.

- **`ssl=` in a database connection string.** Use the `sslmode` parameter instead. The server needs this to start, whichever release you upgrade from.
- **`channel_binding=require`.** Check how that connection logs in. Delete the parameter for a token or any method besides a SCRAM password, or the server won't start.
- **`auth.server/authorizer@v1`.** If your own authorization service replaces the built-in roles, change this to `auth.server/authorizer@v2` in the new release's settings (`server.config` on Kubernetes). Release 0.20.0 doesn't start with `@v1`, while the old release accepts nothing else.
- **`X-Cma-Extension-Interface`.** A service or proxy that checks this header has to accept both versions.
- **`cma-onprem` or relative paths.** These matter on Docker Compose when you upgrade from 0.15.0 or earlier with your own Compose files or mounts. In the new `.env`, `compose.config.yaml`, and Compose files, rename the service to `cma-server`, move container paths to `/etc/cma-server/` and `/run/cma-server/`, and adjust relative paths such as `./bin` to `../bin`. Don't rename host paths.

The search can't judge authorization rules. Release 0.20.0 renames some actions and splits others, so a deny on an old name misses the new name, and allowing every `list` action lets people read each other's memories. Review those rules by hand and update the service before the servers.